Tomasz tests a hospital vendor's interface and is writing automated checks. He needs to know how a grouped request labels itself and which label to expect on the server's reply.

The bundle reference in the `fhir-developer` skill, from Anthropic's Claude for Healthcare plugin, shows both sides. A FHIR Bundle is a resource that groups several entries. The request has `"resourceType": "Bundle"` and a `"type"` of `"transaction"` (all entries succeed or fail together) or `"batch"` (entries are processed independently). The server replies with a Bundle too. Its `"type"` is `"transaction-response"` when a transaction succeeds, and `"batch-response"` for a batch. For a batch request, Tomasz asserts that the reply contains:

```json
{
  "resourceType": "Bundle",
  "type": "batch-response"
}
```

He applies the `"transaction-response"` check only to transactions that succeeded.